`/goal` followed by a condition sets a goal in Claude Code, meaning a completion condition that Claude keeps working toward:

```text
/goal all tests in test/auth pass and the lint step is clean
```

Setting it starts a turn immediately, and the condition itself serves as the directive, so you don't send a separate prompt. While the goal is active, a `◎ /goal active` indicator shows how long it has been running.